**I assumed web search would be one more item in the session's `tools:` array, next to my restaurant finder. Is that how it works with Claude?**

Not quite: the two are different kinds of tools with different homes in Claude for Foundation Models, the beta Swift package for the OS 27 betas.

Your restaurant finder is a client-side tool. It conforms to `Tool`, goes to `LanguageModelSession`, and the framework runs it on the device when Claude calls it. Web search, web fetch and code execution are server tools. They are listed in `serverTools:` on `ClaudeLanguageModel` and execute on Anthropic's infrastructure within one round trip, leaving nothing to call on the device.

```swift
let model = ClaudeLanguageModel(
  name: .sonnet5,
  auth: auth,
  serverTools: [.webSearch(maxUses: 5)]
)
let session = LanguageModelSession(model: model, tools: [FindRestaurantsTool()])
```